**`container.id` in Claude Skills requests**

`container.id` identifies the container from a previous Claude API response that used Skills, a beta feature called through `client.beta.messages.create()` in the Anthropic Python SDK. Using that ID to reuse the container avoids reloading the skills. The October 2025 Claude Cookbook notebook "Introduction to Claude Skills" recommends this as a way to optimize token use.